The `/explore-data` skill of Anthropic's Data Analyst plugin flags possible data quality issues when it profiles a dataset, such as placeholder values or inconsistent value formats. The skill describes these flags as heuristic. In its words, "not every flag is a real problem, but each is worth a quick look". A flag in the profile therefore marks something to check and does not confirm a defect.